Someone who wants Claude to explain solar panels might type, "I need to know about those things people put on their roofs that use sun - those solar panel things, I think they're called." That wording is vague and circles the topic. Replacing it with "Write three paragraphs about how solar panels work" leads with the task and says exactly what to produce, which is what being "clear" means in a prompt to Claude.